**A stopping tunnel client in a Claude Enterprise tunnel stack**

A stopping tunnel client does two things during a change to a running Claude Enterprise MCP tunnel stack: it takes no new requests, and it gives calls that are already open as much as 60 seconds to end. The change procedure as a whole is meant to roll out an edit while interrupting as few calls as it can. For Helm installs, the Helm upgrade options explain how to allow open calls more time and what to do about a lost chart digest.